# What Claude can reach on your machine during a Cowork task

During a Cowork task, three conditions govern Claude's access to your folders, which never leave your machine. Access goes through Claude Desktop, the app has to be open, and only directories you chose to link are in reach. Those are your connected folders. Treating that list as the full extent of Claude's reach would be a mistake, because local MCP servers, desktop extensions, and computer use, the feature that lets Claude operate your screen directly, can go beyond the connected folders.